**Telling Claude what to look for in a review**

For Claude to review every pull request against an organization's own standards, those standards have to be written down. The policy splits the review into passes, one for bugs and logical errors, one for security and vulnerabilities, and one for compliance with design principles, the spec in spec.md and the implementation plan in plan.md. It draws the line between Important findings and Nits and lists what to leave out. In Anthropic's AI-native SDLC playbook (August 21, 2026), the tech lead writes this policy at the repo root as REVIEW.md.